**Users paste a link to a PDF. How do I turn that into an upload?**

*So our app has a form where people drop in a web address, and I'd like the document behind it uploaded with the Anthropic Java SDK. Do I just hand the SDK the address as text?*

Pass the URL's stream rather than its text. Your code opens the address with `URI.create(...).toURL().openStream()`, which yields an `InputStream`. That stream goes into `value(...)` on the builder of `MultipartField`, the SDK's wrapper for file content, along with a filename and a content type.

```java
FileUploadParams params = FileUploadParams.builder()
    .file(
        MultipartField.<InputStream>builder()
            .value(URI.create("https://example.com/path/to/file").toURL().openStream())
            .filename("document.pdf")
            .contentType("application/pdf")
            .build()
    )
    .build();

FileMetadata fileMetadata = client.files().upload(params);
```

Import `java.net.URI` and `java.io.InputStream`. The `client` variable is an `AnthropicClient`.